**Exercises: assembling a preserved-thinking capture set**

On Claude models with preserved thinking, including Claude Fable 5.2 and Claude Mythos 5.2, the Claude API accepts a replayed `thinking` block only when the conversation before it matches the record in its `signature`. A capture set is the collection of saved request bodies used to find mismatches.

**1.** A coding agent made 9 requests in one conversation and 14 in another. What should be on disk?

*Answer:* Two `.jsonl` files, one with 9 lines and one with 14. The format is JSON Lines, with a file for each conversation and a request body on each line.

**2.** To save space, a teammate shortens the `signature` strings and drops the `thinking` blocks. Is the set still usable?

*Answer:* No. Assistant turns must carry both exactly as the API returned them.

**3.** The set has 20 conversations, each of three turns. The agent compacts long histories, loads plugins and resumes saved sessions. What is wrong?

*Answer:* The size is fine, since ten to thirty conversations suffice. The mix is not. Add one that runs long enough to trigger compaction or truncation, one that connects a plugin or tool partway through, and one picked up from storage or after a restart. These files are later replayed against the API as the test slice, so a missing path goes untested.

**4.** Someone proposes checking in a regression eval built from the set.

*Answer:* Decline. The files are real user conversations, so neither they nor a derived eval set is ever committed. They stay outside the repository or ignored by version control, are processed on a machine permitted to hold them, and are deleted at the end.